**Context editing: measure it before counting on savings**

Context editing is a token-hygiene lever on Claude Platform. Token hygiene as a category is a free win, meaning it lowers spend without lowering output quality, but this particular lever carries a caveat. Anthropic measured it on two runs. On the short run it cost more than it saved, and on the long run it changed nothing. Those results are internal and directional, so test it on your own workload.